**Does the Claude Code data engineering webinar cover writing design docs, and are those docs meant for Claude as well as for people?**

Yes on both counts. Anthropic's "Claude Code for Data Engineering" webinar teaches how to construct requirements and design documentation through iterative dialogue with Claude, so the documents take shape over repeated back-and-forth exchanges. The webinar also names two audiences for the result. The documentation is structured so that human teammates can act on it and Claude sessions can act on it too. In Anthropic's words, it is "structured so both human teammates and Claude sessions can act on it."